**More reading than the question called for**

Logs from a report-writing assistant show Claude Opus 5.6 pulling in more material through its search and document tools than Claude Opus 5.5 did for similar questions. This can happen on some tasks, and the extra reading is sometimes unnecessary. Because the assistant does non-coding work, the remedy fits; a coding agent should go without it. That remedy is a research-focusing instruction placed first in the system prompt:

```text
Keep each tool output small. Use narrow search terms and print only the few lines or the one section you need. Widen only if the first look misses. The reader sees only your final answer, not your research, so anything you found and left out is lost to them.
```